An agent working through a large refactoring job fills its context window a little more with every turn. If that agent runs on Claude Haiku 4.5 or Claude Sonnet 4.5, the model follows how much room is left as the conversation proceeds, so it can manage the remaining work against real capacity rather than an estimate. This tracking is named context awareness. The pair of models just listed is the complete set: other Claude models on the Claude API lack it. Note that Anthropic-operated platforms have retired Claude Sonnet 4.5.